One misconfiguration could let an MCP server pass off an agent token as a grant, the short-lived JWT that an authorization server exchanges for an OAuth access token. Operators of self-hosted Claude Managed Agents who use workload authorization grants (beta) avoid it by reviewing one setting for every authorization server they list, and leaving out each token endpoint. The setting in question is `agent_identity.direct.audiences`.